**Q: A Go colleague told me to call `thread.LastMessage()` after streaming. I'm in TypeScript, sometimes Python or Ruby. Is it the same there?**

No. That call belongs to the Go SDK. In Python, TypeScript, and Ruby, the helper for Claude's message threads streams a turn with `thread.stream(...)`, and the finished response comes from the stream rather than from the thread:

- TypeScript: `stream.finalMessage()`
- Python: `stream.get_final_message()`
- Ruby: `stream.accumulated_message`

Let the stream run to its end, since the helper records the response when `message_stop` arrives. Message threads are a beta Messages API feature (header `message-threads-2026-08-12`, which the helper adds) in which the server keeps the conversation for a short time and later turns send only the new messages.